**Why would I look at `pg_stat_activity` mid-upgrade? My servers are already scaled to zero.** *Self-hosted Claude Managed Agents on Kubernetes.*

You look because the new release migrates the database schema before it starts your server, and that migration can be blocked. Two things can block it: a long-running query and a long-running transaction. Either one is enough by itself, so checking only for slow queries misses half the risk.

Open `pg_stat_activity` in your database after the backup and confirm that it shows neither. Once it's clear, upgrade the server chart from the new archive's top directory:

```bash
helm upgrade cma-server kubernetes/server/chart --namespace cma-server -f cma-server-values.yaml --wait
```

With a database larger than a few gigabytes, add `--timeout 30m`. With autoscaling, this command doesn't start stopped servers, and the two steps for autoscaled servers apply.